"Too expensive compared with what?" a product manager asks when an engineer proposes skipping a strong Claude tier for their screenplay-feedback tool. The engineer has a single projected figure and no stated benchmark.

The cost-plausibility screen of a Claude API model × effort search defines the comparison. A tier's low-effort cell is measured against the medium-effort cell of the next tier down. The tier fails this price bar only if no projection within the documented error band brings its low cell under that medium cell.

One figure cannot establish "can't". Measured projection errors have run about 2× optimistic and 2.8× pessimistic, so the engineer needs to check across the band; such numbers are worth re-measuring on the tool's own eval. Failing the bar is also just half the test, since exclusion further requires that no token-economy evidence suggests the tier closes the gap.